Inventory reports under `inventory/` and the bucket's configuration are readable by an IAM role that also reads and writes objects in `slab/`, `media/` and `slab-manifest/`. The same role lists all four prefixes, and its listing of unfinished multipart uploads extends to any part of the bucket. It never removes an object version. In an Amazon S3 bucket set up as customer-owned storage for the Enterprise Frontier Safeguards beta, this is the `maintenance` role that Anthropic uses.